Hidden rows and tabs can hold overrides or stale calculations, and a cell that appears to be a formula may really be a hardcoded value pasted over it. Links between sheets break when cells move or are deleted, thousands get mixed with millions, percentages get stored as whole numbers, and circular references arise on purpose or by accident. Each of these is on the formula-level checklist that `audit-xls`, a skill in the earnings-reviewer plugin of anthropics/financial-services on GitHub, applies regardless of the scope selected.